**I assumed the Gem integration for Claude only answers reporting questions, like hiring numbers. Is that all it does?**

No, analytics is only one of four uses that Gem's listing in the Claude marketplace names. The integration is called the Gem MCP, and it connects Gem recruiting data to Claude. According to the listing, with it "you can query hiring analytics, pull applications, rediscover past talent, and take bulk actions in natural language." So beyond asking about hiring numbers, the listing says a user can retrieve applications, find past talent again and act in bulk. All four are requested from Claude in ordinary language.